`/auto-mode-setup`, Claude Code's command for drafting auto mode environment entries, opens with an extra question when `~/.claude/settings.json` already holds `autoMode` entries: add to your environment list, or replace it? Rules you wrote are kept under either answer. The choice matters for `"$defaults"`, the literal string that includes the default entries in a list. Adding keeps any `"$defaults"` entry already in `environment`. Replacing loses it, so put it back if you want the default entries:

```json
{
  "autoMode": {
    "environment": [
      "$defaults",
      "Source control: github.example.com/acme-corp and all repos under it"
    ]
  }
}
```